# Retrospective: Reworking Hindi Product Copy in a Claude Pipeline

This illustrative retrospective follows a retailer that uses Claude Sonnet 5.6 through the Messages API to adapt short product briefs into customer-facing Hindi text. After the first review round, the team audited its setup against the three multilingual best practices for Claude: give clear language context, use native scripts, and consider cultural context.

**Finding 1: no languages were named.** The prompt read only "Rewrite this for customers." Claude can detect the target language automatically, but results are more reliable when the prompt states the input language and the output language. *Change:* the prompt now says which language the brief is in and that the copy must be in Hindi.

**Finding 2: Hindi notes were romanized.** An import step converted staff notes into Latin letters, a process called transliteration. Optimal results come from text submitted in its native script. *Change:* the conversion was removed, and notes go to Claude as written.

**Finding 3: nothing asked for natural phrasing.** For better fluency, a prompt can ask Claude to use "idiomatic speech as if it were a native speaker." *Change:* that wording was added.

**Finding 4: the job was framed as word substitution.** Pure translation often falls short, because effective communication frequently depends on cultural and regional awareness. *Change:* each brief now describes the audience and region.

The revised prompt reads:

```text
The brief is in English; staff notes are in Hindi.
Write the product copy in Hindi for shoppers in northern India.
Use idiomatic speech as if it were a native speaker.
```

**Follow-up.** General prompt engineering guidance applies to multilingual work too and can raise output quality further, so the team will review the prompt against it next.